**Why a sandbox request fails with a 403 in Chat on 3P**

Suppose Claude runs `pip install` while analyzing a file in Chat in Claude Desktop on third-party (3P), version 2.42304.0 or later, and the output reads:

```
Tunnel connection failed: 403 Forbidden
```

That message means the advanced file analysis sandbox blocked a request to a host that isn't permitted, such as one missing from the admin's `allowedEgressHosts` list. Any web request blocked this way comes back as `403 Forbidden`, and the response carries the header `X-Proxy-Error: blocked-by-allowlist`.